# Elicitation and version negotiation for remote MCP servers in Claude

A tool call sometimes can't finish without something that only the person can supply. The Model Context Protocol (MCP) handles this with elicitation, which lets a remote MCP server ask the person using Claude for input while the call is in progress. A request takes one of two shapes. In a form, the server sends a schema and Claude builds the fields from it. In a link, the server sends a URL and the person opens it in their browser.

Whether a server can count on either shape depends on the MCP specification version in use. The version to target is 2026-07-28. On 2025-11-25 and earlier, a server shouldn't rely on forms or links in Claude.

Claude chooses the version by asking. It calls `server/discover` to learn which versions the server supports, and two conditions must hold for the newer version to be used: the answer arrives within a second or two, and `supportedVersions` includes `2026-07-28`. When either condition fails, Claude uses the older `initialize` handshake.

Targeting 2026-07-28 doesn't mean dropping the rest. Some Claude connections go straight to `initialize` without asking first, and a server that speaks only 2026-07-28 has no way to answer them. The same endpoint should therefore keep serving older versions alongside the new one.

The SDK matters too. `@modelcontextprotocol/sdk` 1.x goes no further than 2025-11-25, so it can't reach the target version. Build with `@modelcontextprotocol/server` 2.x or with Python `mcp` 2.x.